**Should I reset the transcript only when `trigger` is `"clear"`?**

*I gate my TypeScript Agent SDK reset logic on `message.trigger === "clear"`. Seems safest.*

Remove that gate. Reset your transcript on every `conversation_reset` message, even when `trigger` is missing or holds a value you don't recognize. On `SDKConversationResetMessage`, which signals that the conversation was replaced without ending the session, `trigger` is an optional field describing what discarded the conversation. Its declared values are `"clear"`, `"plan_mode_exit"`, `"fresh_session"`, and `"onboarding"`. The field requires Claude Code v2.1.281 or later, so on an earlier version your check would never pass and the old transcript would stay on screen.